**Reading old turns, writing only new ones**

In a well-cached conversation with Claude on the Messages API, each request pulls the messages from the previous request out of the prompt cache and writes just the additions: Claude's last reply and the user's new question. This happens because the cached portion always extends through the user's latest message, so the next request finds nearly all of its history already stored. The feature that produces this pattern is automatic caching, which an app enables by sending `cache_control` at the top level of each `messages.create()` call.